**`HTTPS_PROXY` belongs on two of the three MCP tunnel services**

`HTTPS_PROXY` is added to `docker-compose.yaml` only when the network hosting a Claude Enterprise MCP tunnel has a forward proxy, and then just to `tunnel-client` and `setup`. The client already has an `environment` key to hold the line. `setup` has none, so you create one, unless you deleted that service to use your own server certificate, in which case there is nothing to edit.

```yaml
  setup:
    environment:
      HTTPS_PROXY: http://proxy.example.corp:3128

  tunnel-client:
    environment:
      TUNNEL_ID: ${TUNNEL_ID:?}
      HTTPS_PROXY: http://proxy.example.corp:3128
```